Billing costs for ClickHouse Cloud can be reviewed inside a conversation with Claude, alongside other tasks such as monitoring service backups and running read-only SQL queries. The integration that makes this cost review available is the ClickHouse connector, found in the Claude marketplace. Among the connector's listed tools, the one named for cost is `get_organization_cost`.